**Q: What does Presien actually do? I keep seeing the name next to construction safety.**

A: Presien builds computer vision models that run directly on heavy machinery in construction and mining, where they detect safety hazards and blind spots in real time. It describes itself as a physical AI company, and Anthropic's case study on Presien lists it as a startup in the Asia Pacific region. The company spent six years building those vision models and its proprietary data infrastructure. That work gave it a continuous stream of real-world physical data from active sites worldwide, which Presien later connected to Claude.